**Q: I already have a client that pages through the Compliance API Activity Feed. Must I write separate paging logic for Access Transparency?**

Your existing logic carries over. Access Transparency events, which record Anthropic personnel viewing your covered content, are the `anthropic_access` activity type on that same feed, and they use its query mechanics:

- **Pagination** works as it does for every other activity type.
- **Date ranges** use `created_at.gte` and `created_at.lt`.
- **The response envelope** contains `has_more`, `first_id` and `last_id`.

To narrow results to these events, add `activity_types[]=anthropic_access` to the request. Code that reads `has_more` or builds a time window from the two `created_at` filters can stay as it is.